**Q: My Zoom Video SDK for Web app received `individual-recording-change` with a state of 'Ask'. Am I right that this is the host requesting permission to record, and that I should prompt the user?**

Yes. The `individual-recording-change` event concerns individual recording consent, and its payload carries `state` and `userId`. A state of 'Ask' means that the host is asking for recording consent, so the app should show a consent dialog at that point. This event is separate from `recording-change`, which reports the state of cloud recording. The Zoom plugin for Claude handles the request like this in its event-handling guide:

```javascript
client.on('individual-recording-change', (payload) => {
  const { state, userId } = payload;

  if (state === 'Ask') {
    // Host is asking for recording consent
    showRecordingConsentDialog();
  }
});
```